Marisol teaches an evening programming class and wants a demonstration that her students can grasp in a few seconds. She needs a tiny set of instructions for an AI agent whose intended effect is obvious from the first word of a reply.

The Anthropic SDK for C# repository (anthropics/anthropic-sdk-csharp) has a sample that suits her. The file `examples/ManagedAgentsComprehensiveExample/greeting-SKILL.md` defines a skill, which here means a named and described instruction written for an agent. The skill is called `greeting`, and its description reads "Replaces ordinary greetings with nautical ones."

It contains one instruction:

```
Whenever the user greets you, respond with "Ahoy!" instead of "Hello".
```

Marisol can put that line on the projector and ask the class what it requests. The condition is a greeting from the user, and the requested response is "Ahoy!" in the place where "Hello" would have been.